A recruiter named Joelle does not write code, and her company's Enterprise plan gives her a Standard seat along with Cowork. She sees engineers sending Claude private messages and assumes she needs their kind of seat. Her administrator is about to request a seat change for her.

No seat change is needed. The Claude Code 2.1.285 release notes of September 29, 2026 reported that Claude Tag added direct messages with Claude for members on an Enterprise plan Standard or Usage-Based Chat seat who also have Cowork. A seat that includes Claude Code was no longer required.

The administrator should check two things for Joelle: that her Enterprise seat is Standard or Usage-Based Chat, and that she also has Cowork. The addition covered members who meet both conditions, so she qualifies on the seat she already holds.